About a minute is the delay to expect when Claude API span export to an OpenTelemetry destination is turned on or off. After a destination (an OTLP endpoint) is disabled or deleted, deliveries stop within that time, and after a disabled one is brought back, they resume within it. Bringing one back has an order: correct the cause, open the destination's page in the Claude Console, verify with **Send test**, and click **Enable**.